Weeks ago, a graduate student named Wei told Claude Code to remember a preference for his thesis analysis scripts. He keeps seeing messages such as "Recalled 2 memories" and wonders what exactly has been written down, since one of his preferences has changed.

Those notes are auto memory, which Claude writes itself based on a user's corrections and preferences. To open what Claude has saved, Wei runs this command inside a session:

```text
/memory
```

If the **Open auto-memory folder** option appears, selecting it gives him the markdown files, which he can read, edit, or delete. The files on his machine are plain markdown, so he can correct the outdated note or remove it at any time.